The pitch-deck skill's content mapping reference, in Anthropic's anthropics/financial-services repository, states the formatting principle for financial summary slides as "Clearly distinguish historical (A) from projected (E) data." The letter A marks a period of actual results, and E marks a period of estimates. The example column headers that it gives run from two earlier years through the actual year to two estimated years:

```
Metric | FY[Year-2] | FY[Year-1] | FY[Year]A | FY[Year+1]E | FY[Year+2]E
```